**Amazon Bedrock's model lifecycle page**

Amazon Bedrock's model lifecycle page gives the current retirement date of any model on Bedrock, Claude models included. It's the place to check because Bedrock is a partner-operated platform, and on such platforms the partner sets lifecycle dates. Those dates can differ from the Claude API schedule, so a model may be deprecated or retired at a different time on Bedrock than on the Claude API.